**Memory tool: availability and data handling**

The memory tool, which lets Claude store and retrieve files across conversations, is available on every model through the Messages API. Its status is stable on the Claude API, Amazon Bedrock, Amazon Bedrock (bedrock-runtime), Claude Platform on AWS, Claude Models on Google Cloud (both Anthropic managed and Google managed) and Microsoft Foundry. The tool is eligible for zero data retention, with restrictions that apply to Covered Models, and it is eligible for HIPAA readiness. Memory storage is client-side, so you control data retention for the files.